**Why a finished classifier run may not show its answer**

An approval or a request for changes makes Claude Approvals evaluate a pull request again, and that next evaluation is when a classifier's answer becomes visible, in a form like "`repo/change_risk`: reported `low` (advisory)". Finishing the run isn't enough when the rule is enforced, because the line stays as it was. Runs last up to 10 minutes unless `def.yml`, the classifier's definition file, allows more time. Until the refresh, the line keeps its initial text, "no result recorded yet". This describes the public beta on Team and Enterprise plans.